**Q: I'm new to the math-proof plugin. What is the judge in `/math-proof:siege` supposed to do when two rounds in a row get nowhere?**

From round ESC_ROUND on, if the last two rounds made no progress on the chain toward the goal, the plan brief has the judge write 'main line stalled — no universal progress' and add one line on how its sketch or decomposition differs from last round's. Opening another special case, or turning to other routes for breadth, is ruled out. Unless the judge is due to return to an already proved goal and conclude, the round's wave of queries goes to the missing statement, the one unproved step. The judge's own sketch must change: either a different mechanism for the same statement, or a different decomposition with a different missing statement.